**Q: When a user switches tone settings in our chat app, we regenerate the whole history with new instructions. We also seed the assistant's first words. Do these habits carry over to Claude Fable 5.2?**

Both get replaced, depending on your current model. If you're on Claude Opus 4.7 or earlier and rebuild the history to update instructions, send a mid-conversation system message instead. Keeping the history append-only matters on Claude Fable 5.2, because editing earlier turns invalidates thinking blocks. Seeding the reply is called an assistant prefill. Code from Claude Opus 4.5 or earlier should replace prefills with system prompt instructions that describe the opening or format you want. A Claude Opus 4.5 app makes both changes.